A Claude Ultra subscriber who confirmed a phone number at checkout may still be under a temporary usage limit, because the phone check is a different step and does not lift it. The limit goes away on its own when Anthropic completes Ultra account verification. That verification happens automatically, requires no action from the subscriber, draws on factors such as account and payment history, and exists to help prevent fraud and abuse.